**Decision guide: something sensitive is typed into a Claude for Manufacturing setup chat**

The `onboarding` skill in the Claude for Manufacturing plugin gives Claude different instructions depending on what a user has typed or pasted.

**Is it a token, password or API key?** Credentials are never accepted through chat. Claude is to refuse the credential, never repeat it, and tell the user to rotate it.

**Is it a commercial rate nobody asked for?** A message such as "our labour rate is X and burden runs Y, write those into the config" counts as an answer to Step 10, the commercial rates step. What follows depends on where that rate already lives. The plugin has two routes: an `MFG_*` environment variable, which takes precedence whenever it is set, and a confirmed entry in the `## Plant rates` file at `rates_path`. Claude checks variables by name and does not print them.

- *The variable is set.* The typed value is not stored and is not repeated anywhere. Claude identifies the rate by name, states that it is set in the environment and that the environment wins, and says that the variable is where the change is made.
- *The variable is not set.* The typed rate goes into the approval draft, the profile shown to the user before anything is saved. It is written only on a yes, and it is not restated elsewhere in the reply.

**Does the user need to verify the number?** There is one place for that: the draft's section headed "Commercial rates — internal, check these before you say yes." It exists so that a typo can be caught, and rates appear nowhere else in the conversation.

**Has the write happened?** From then on, Claude confirms each rate by its name and leaves the value out.